A board-game publisher's Claude Haiku 4.5 assistant handles two queues: patching the online rules engine and digging through old rulebooks for answers. The job scheduler already records which queue each request came from.

With the advisor tool (beta, header `advisor-tool-2026-03-01`), Haiku is the executor and can consult a stronger advisor model. Anthropic's Haiku coding block is a system prompt that helps coding, but a close variant cost roughly 4 percentage points of accuracy on an internal browse-comprehension benchmark. Mixed traffic leaves two choices. The publisher can keep the standard suggested timing and advice blocks everywhere, or gate the swap on a workload-type signal it already computes. The queue name is such a signal:

```python
# Variables hold the prompt texts; job.queue is the app's own label
if job.queue == "rules-engine":
    advisor_prompt = HAIKU_CODING_BLOCK
else:
    advisor_prompt = TIMING_BLOCK + "\n\n" + ADVICE_BLOCK
```

In this Python sketch, lookup requests never receive the coding block.